**`CLAUDE_TEST_ENVIRONMENT_ID` and `E2E_REPLY_DIR` as required inputs**

These two variables are mandatory for Claude Code's example end-to-end test of a self-hosted environment (public beta on Team and Enterprise plans). The first holds the test environment's `ccpool_...` ID, with the legacy `CLAUDE_TEST_POOL_ID` as a fallback. The second names the directory where the runner's Stop hook writes replies. The script stops immediately if either is unset, and also if the directory doesn't exist, since the hook needs it:

```bash
[ -d "$E2E_REPLY_DIR" ] || {
  echo "FAIL: E2E_REPLY_DIR ($E2E_REPLY_DIR) does not exist. The Stop hook on the runner needs it." >&2
  exit 1
}
```